A developer who needs to know the order in which a Zoom Meeting SDK app on macOS starts, runs and shuts down, and where it can break, can find both in one short document. That document sets out six core steps and four failure domains. It is titled macOS Lifecycle Workflow and belongs to the Meeting SDK skill of the Zoom plugin for Claude, which lives at `partner-built/zoom-plugin` in the GitHub repository `anthropics/knowledge-work-plugins`.